Two odd results came out of a sanity check on an evaluation for a Claude-based code-review bot. Feeding in the reference answers scored only 60%, and feeding in empty strings passed many cases.

Each result has its own diagnosis. The reference answers are the oracle, an input that should score near 100%. When the oracle doesn't pass, the harness or the grader is broken, so the developer should inspect both the code around the Claude API call and the scoring function.

The empty strings are the null baseline, an input that should fail. When the null baseline doesn't fail, the grader is too lenient. One thing to look for in a detection task like this is a grader that gives an empty output the same label as a careful "no problems found". Both faults need fixing before the first full pass.